`cmek_key_unreachable` is a Claude Messages API error code that comes with a 503 error. It means the request failed because Anthropic can't reach the customer-managed encryption key (CMEK), for example during an outage of your key management service. Requests that return this code can be retried, although they keep failing until Anthropic can reach the key again.